`Your apiKeyHelper script is failing` is the Claude Code error for a helper command that returned no key. Claude Code ran the command in the `apiKeyHelper` setting, got no key back, and the request reached the API with a placeholder credential, which the API rejected with `401`. A panel in the terminal identifies the cause: the command exited with an error or timed out, it printed nothing to stdout, or it printed something besides the key.

```text
Your apiKeyHelper script is failing · This usually means you need to re-authenticate with your provider · Run /status to see the script's error output
```